Two weeks ago Lucas, a DevOps engineer at a game company, switched on an option that keeps real values from being sent onward by the proxy that his Claude Code runners use. Now a teammate suggests going back to last month's build to escape a bug.

The option is a redact setting of the self-hosted Agent Proxy, and it limits how far back a rollback can go. With a redact setting on, Lucas must not roll back to a version from before he set it, because an older proxy can ignore the setting and send the real values.

Last month's build predates the setting, so it is off the table. Lucas compares the date he set the redact setting with his version records before choosing any rollback target.